**Around mid-October 2026 my Claude Managed Agents agent stopped getting search results from a site I list in `allowed_domains`. Bug?**

Your organization's settings are the likelier cause. Claude Managed Agents sessions began following the web search settings on the **Capabilities** page of the Claude Console in two steps: the **Allow web search** setting on October 6, 2026, and the web search domain restrictions on October 14, 2026.

Since the second date, the agent receives only results that both filters allow: the organization's domain restrictions, and the `allowed_domains` or `blocked_domains` list on the agent's `web_search` tool. Naming the site on the tool isn't enough if the organization's restrictions exclude it, so check the Capabilities page for that domain.